`error_during_execution` is the subtype of the `result` message that Claude Code writes to stdout when it refuses to resume a session into its git worktree (isolated checkout) and the run uses `--output-format stream-json`. The message's `errors` array holds the same text as the printed `Error:` message. An Agent SDK application therefore receives the reason for the refusal rather than only a non-zero exit. Before Claude Code v2.1.260, a worktree-resume refusal produced no `result` message.